A city's pothole-report sorter sends Claude the same routing rules with each incoming report, along with some boilerplate nobody has pruned. Which cleanup comes first?

Prompt caching, which bills repeated context at the cache-read price, is the first lever to try on Claude Platform. It has no quality cost and speeds up responses. On Anthropic's small triage agent it cut cost by 83% to 86%, and on a research agent by a factor of 4.8 to 7.2. Input trimming, meaning removal of unneeded tokens, then took a further 21% to 26% off the triage agent's bill at neutral latency.

With a `response` from the Python SDK's `client.messages.create`, this shows whether caching is engaged:

```python
usage = response.usage
print(usage.cache_read_input_tokens, usage.input_tokens, usage.cache_creation_input_tokens)
```

If the first number is small next to the other two combined, the developer should check that caching is on and the prefix stays the same between requests.